**Restarted the worker, new MCP tool still missing**

*Our MCP server gained a `cancel_order` tool. I bounced the self-hosted worker so it would relist everything, yet the agent never calls it. What did I skip?*

You skipped the declaration. With Claude Managed Agents (beta), an MCP server wrapped as custom tools needs two steps whenever its tools change, in this order:

1. Declare the tools again as `custom` tools, either on the agent or on a session by updating its agent configuration. The session must be idle for that second route.
2. Restart the self-hosted sandbox worker, which lists the server's tools only once, at startup.

A restart refreshes what the worker can serve, while the declaration is what gives the agent the `cancel_order` definition.